**Finding the country and reference value inside a profile**

Noor builds reports for a translation agency. She wants a column with each profile's country and another with its reference value, but after listing her organization's Claude API user profiles she finds neither at the top level of the JSON.

Both are nested. In the example response of the beta endpoint `GET /v1/user_profiles` (List User Profiles), they sit in `external_user_details`, next to a second nested object, `programs`:

```json
{
  "external_user_details": {
    "account_status": "active",
    "country": "US",
    "email_hash": null,
    "entity_type": "business",
    "name_hash": null,
    "onboarded_at": "2024-11-02T08:15:00Z",
    "reference_id": "user_12345"
  },
  "programs": {
    "cyber": { "requirements": null, "status": "active", "tiers": {} },
    "efs": null
  }
}
```

Noor reads `external_user_details.country` and `external_user_details.reference_id`. The `programs` object holds `cyber`, with `requirements`, `status` and `tiers`, and `efs`. Since the example shows `null` for `email_hash`, `name_hash`, `requirements` and `efs`, her report code accepts null there.